Priya is deputy director of a community theater. This month she must promote a spring season, hire a box office manager and welcome two new trustees.

The "Extend your team" skills in Anthropic's Claude for Nonprofits plugin cover all three jobs. For marketing, she can plan a campaign sized to her team's bandwidth, teach Claude to draft in the theater's voice, and get a second read on content before it goes out. For hiring and people, she can build a job post with an interview guide and scoring rubric, plan the new hire's first 90 days, and answer staff questions from the theater's own handbook. For board and leadership, she can see what skills the board is missing, draft outreach to candidates she has in mind, prepare an orientation packet for new members, and plan the deck for the next meeting.